Priya, a freelance developer, chats with Claude in the browser, codes in Claude Code, and is building a small app on the API. She wonders whether linking Claude to her outside services is a browser-only trick. Connectors, which let Claude access apps and services and act in them, work across Claude, Claude Desktop, Claude Code and the API. On the API, the route is the MCP Connector.

Availability depends on the kind. Web connectors are available to all users on Claude, Cowork, Claude Desktop and Claude Mobile (iOS and Android). Desktop extensions are also available to all users, on Claude Desktop. When Priya switches to her phone, web connectors are the kind available to her, and for a desktop extension she opens Claude Desktop.